# Forum thread: "Compliance API won't delete my project, and now I'm getting 429s"

**Question.** I'm deleting projects with `DELETE /v1/compliance/apps/projects/{project_id}`. One project in the new projects experience fails every time with a 409:

```text
The "chan_01Hq7ZkXw3Tn5vB8mRc2LdPy" project was not deleted as it has sessions attached to it that this API cannot delete.
```

Later in the batch other deletes started returning 429, though we're far below 600 requests a minute. Is the project half deleted? Should I keep looping?

**Accepted answer.** Stop the loop. That 409 repeats until someone removes its cause, and there are three possible causes:

1. The project holds a session this endpoint can't delete. Examples are a thread connected to the owner's computer, or a thread session that a different user owns or started.
2. A chat is connected to the owner's computer.
3. The project contains more than 5,000 sessions.

The refused request removed nothing. If an earlier request for the same project deleted some sessions, they remain deleted.

For a thread connected to the owner's computer, the owner has to act. They can disconnect the computer from the thread in Claude, resolve the thread, or delete it, and then you send the delete again. In most cases the owner can also delete the project in Claude, although that route can leave some sessions behind too. If both routes fail, contact your Anthropic representative and give them the `request-id` response header.

**Follow-up on the 429s.** Your parent organization has a delete budget apart from the shared 600 requests per minute. Project and file deletes in the new projects experience can run it out, which would explain a 429 at low overall traffic. Other keys under your parent organization also draw on the shared 600, so check their traffic as well.